A request for "casual" content calls for lower formality and higher energy, which are both settings of tone, meaning how a brand speaks in a given moment. It does not call for any change to voice, the personality that the brand keeps everywhere. Treating such a request as a reason to alter voice is the mistake named "confusing voice with tone" in the brand-voice-enforcement skill of Tribe AI's Brand Voice plugin for Claude Cowork.